"Which websites should be linking to us but aren't?" asked Hana, communications lead at a cycling charity. She also wanted candidates judged one at a time, with no mass emailing involved.

Semrush Skills - Automations.app, a plugin in the Claude marketplace, includes a skill called `semrush-backlink-gap` that addresses both points. It plans a Semrush Backlink Gap analysis and manually qualifies relevant referring domains. A referring domain is a website from which a link comes, and qualifying one means deciding whether it is a worthwhile candidate.

The listing places this qualification outside automated outreach, which suits Hana's wish to avoid bulk messages. She would use the skill to plan the Backlink Gap analysis and to qualify relevant domains manually. A different skill in the same plugin, `semrush-backlink-audit`, handles the review of Backlink Audit findings.